`anthropic_access` and `cmek_preserve`, the Access Transparency events on the Claude Platform Compliance API Activity Feed, do not follow the feed's usual 1-minute indexing lag. An event can become visible up to 2 business days after its `created_at`, the time Anthropic recorded it. A client that polls the feed by `created_at` window should overlap consecutive windows by at least 2 business days for these types, so that a late-indexed event is not dropped.